**Decision guide: does a task fall within the Sanity plugin's stated uses?**

A developer or editor who works with the Sanity content platform can compare a task against the uses named for the Sanity plugin, which is listed in the Claude plugin marketplace on claude.com. The following questions cover each of those uses.

*Does the task involve finding existing content or writing new content in Sanity?* Both directions are covered, since the listing names querying content as well as authoring it.

*Is a GROQ query involved?* The listing names two activities for GROQ queries. One is building a query, and the other is optimizing it.

*Does a schema have to be planned?* Designing schemas is among the plugin's listed uses.

*Is Visual Editing still waiting to be configured?* Setting up Visual Editing is the last use that the listing gives.

A yes to any of these questions places the task within what the marketplace listing describes. The next consideration is what the plugin contains. It integrates with the Sanity content platform through a bundle of three parts, namely slash commands, agent skills and an MCP server. Anyone who wants to inspect the plugin before installing it can follow the "View source" link on its marketplace page.